**I switched Claude Code to a different output style and figured my subagents would pick it up too. Don't styles cover everything in the session?**

Not everything. A Claude Code output style, the instructions that set Claude's role, tone, and response format, reaches two places. The first is the main conversation. The second is a fork, which inherits the entire conversation and system prompt of its parent and therefore gets the style as well.

Other subagents are unaffected. Each of them runs its own system prompt, so the output style you select doesn't alter how they respond. If you change to Explanatory, for example, expect it in the main conversation and in a fork, but not in your other subagents.